**Files in a plugin eval case directory**

A case directory for `claude plugin eval` (Claude Code v2.1.269 or later) is laid out like this:

```text
<case>/
├── prompt.md
├── case.yaml
├── graders/
│   └── <name>.md
├── mocks/
└── <fixtures, scripts, transcripts referenced by case.yaml>
```

`prompt.md` has case and run fields in its frontmatter and the prompt in its body. The optional `case.yaml` holds `context.*` fields, or the whole case in one file. Each `graders/<name>.md` defines one grader, with type and options in frontmatter and the rubric in the body. The optional `mocks/` applies to this case only.